An accountant at a software company is forecasting next quarter's costs for a vendor tool built on Claude. He has heard of two payment arrangements that both draw on the company's commitment with Anthropic, and he needs to know what each one actually pays for.

The two arrangements are Claude Marketplace purchases and linked billing, and they apply the commitment to different things. When a customer buys through Claude Marketplace (in limited preview, for eligible organizations), the commitment goes toward the partner's product. With linked billing (in beta), Anthropic bills the customer's Claude Platform organization directly for the Claude usage inside that product, and this usage can count toward the commitment. Any subscription that the product charges is billed separately under linked billing. If he forecasts for linked billing, he therefore needs two lines: the Claude usage billed by Anthropic, and the product's subscription if it has one.